After opening a savings account at the bank where her checking account is already connected to Claude, a wedding photographer notices the new account is missing from her balances.

In Personal Finance (beta; Pro, Max, and Ultra plans; US only), adding an account at a linked bank means linking that bank again and sharing every account Claude should read. When Claude says the bank is already linked, she chooses "Switch to the new link." The new sign-in replaces the old one, and Claude reads only the accounts shared this time. If she shared just the savings account, Claude would stop reading checking, so she shares both. The same option is the one for fixing a bank.

Had she started by mistake, "Keep it as it is" would keep the existing link and link nothing new.